`BetaGoogleManagedDataControls` is the object that the Claude API's beta Get Google-Managed Data Controls endpoint returns. It holds a user profile's encryption key settings and storage bucket settings for Claude on Google Cloud's Agent Platform, and its `type` field is always `google_managed_data_controls`. Every user profile has one such object. Reading and updating it are allowed, while creating and deleting it are not.